At a mid-sized company, a staff engineer has been asked whether the team could build its own coding helper that works in the background. Before she drafts a proposal, she wants an example of a well-known company that has done this, along with what it built on.

Spotify is such an example. The company built Honk, a background coding agent, and Honk runs on the Agent SDK. An SDK is a software development kit. Her proposal can therefore state the case precisely: Spotify is the builder, Honk is the agent, and the Agent SDK is what it runs on.

For the account of how Honk was built, she can watch the recording of the Code with Claude session in London by Niklas Gustavsson, Spotify's Chief Architect & VP of Engineering.